Amazon Bedrock and Google Cloud's Agent Platform can take the place of the Anthropic API for model requests in a Claude Code self-hosted environment. A runner, the program that executes cloud sessions on your hosts, can send those requests to your own cloud account. This doesn't keep the conversation away from Anthropic: it still goes to `api.anthropic.com` in the session's event stream. Self-hosted environments are off by default and available in public beta on Team and Enterprise plans.